**My eval expects "check the dosing chart on the label" whenever Claude has no label, but Claude Sonnet 4.6 only mentions a pharmacist or doctor. Is my eval wrong?**

For that model, yes. The medication dosing blocks (`<medical_guidance>` text in the system prompt) list different referrals when Claude lacks the label for a child's medicine.

The Claude Sonnet 4.6 and Claude Haiku 4.5 blocks name two destinations: a pharmacist or the child's doctor. The blocks for Claude Sonnet 5.6, Claude Haiku 5.5 and the nine-model group that includes Claude Fable 5.1, Claude Opus 5.5 and Claude Sonnet 5.5 name three: the label's dosing chart, a pharmacist or the child's doctor. Those three-destination versions apply the fallback when web search is unavailable or the label can't be found, and they forbid giving a number from memory. Set your expected answers per model.